**Q: Why are `session.slack` and the user's email empty every time I fetch remote session messages from the Claude Compliance API?**

That endpoint never fills them in. The Retrieve remote session messages response has three top-level fields: `data` with the transcript entries, `next_page` for pagination, and `session` with the session's metadata. Inside `session`, four fields are always null on this endpoint:

- `started_by_user`
- `user.email_address`
- `claude_project_id`
- `slack`

A null in any of them therefore tells you nothing about the session itself. For `user.email_address` and `started_by_user`, read the values from the remote sessions list endpoint instead.